Which files have lost their contents? That question comes up once a self-hosted Claude Managed Agents deployment that uses the Files API has been restored from a database backup. Instructions for answering it are in the documentation inside the new release's archive, and the command that produces the list is the files audit:

```bash
cma-server files audit
```